Marisol, a research coordinator, rewrites the weekly updates Claude drafts for her, making the same corrections each time. The drafts come from her skill, a set of written instructions that Claude opens when a job matches it, and her fixes never reach those instructions. To close that gap, she runs the skill as a test, edits the output into the version she wanted, and gives that version back to Claude in the same chat as the test run:

```
This is a better version of it:

[your improved version]

What would you change about the instructions in the skill in order to do this more reliably?
```

The question is about the skill's instructions, so Claude's answer concerns future updates and not only the one draft in front of her.